Claude Models on Google Cloud comes in a Google managed and an Anthropic managed form, and the Anthropic Java SDK has a different backend for each. The Anthropic managed form needs this pair of dependencies:

```kotlin
implementation("com.anthropic:anthropic-java:3.27.0")
implementation("com.anthropic:anthropic-java-google-cloud:3.27.0")
```

Configuration from the environment draws on Google Application Default Credentials plus two variables, `ANTHROPIC_GOOGLE_CLOUD_PROJECT` and `ANTHROPIC_GOOGLE_CLOUD_WORKSPACE_ID`. The method that reads them is `GoogleCloudBackend.fromEnv()`, and `GoogleCloudBackend.builder()` is the other way to create an instance. This backend, `GoogleCloudBackend`, is in beta.